**A progress line that never shows, then blinks out**

Owen wants translators on his localization team to see "312 of 900 strings translated" while a batch runs from Claude Code. He puts that text in his server's first reply, but nobody sees it. After he adds it to occasional updates, it appears and then disappears.

His Model Context Protocol (MCP) server answers long calls with a task, and the optional `statusMessage` field holds such text. The `/tasks` view in Claude Code shows the value from the server's latest `tasks/get` response, which is the reply to a status check. It doesn't show the value from the first task answer. A `tasks/get` response that omits the field clears it.

Owen should send the current `statusMessage` in every `tasks/get` response. A status message from Claude Code itself, such as `reconnecting…`, can still take its place.